For a language-tutoring chat built in Ruby, a developer wrote a helper that walks through each request, finds the final block and attaches a cache marker to it by hand. The helper has to be adjusted whenever the shape of the request changes.

The Anthropic Ruby SDK can do that placement. Prompt caching on the Claude API is normally marked by setting `cache_control` on an individual block, but `messages.create` also accepts `cache_control:` as a top-level parameter. Given there, the marker is placed automatically on the last cacheable block, which is the job the helper was doing.

```ruby
message = client.messages.create(
  model: :"claude-opus-5-6",
  max_tokens: 16000,
  cache_control: { type: "ephemeral" },
  messages: conversation
)
```

In this code `conversation` is the array of role and content hashes for the lesson so far, and none of them needs its own marker.